The owner of a yoga studio is deciding whether to raise class prices. She wants to see what happens to her revenue at several price points, and when a total surprises her, she wants to know how it was calculated.

Dynamic sheets in Claude Sheets cover both wishes. Claude Sheets is the working spreadsheet, with tabs and formulas, that Claude builds when someone asks for a tracker, budget or financial model in a chat. Anthropic introduced dynamic sheets among the features available with the general availability of Claude Sheets.

In a dynamic sheet, the owner tests scenarios in her model by moving sliders. She can also trace any number back to its formula, so a surprising revenue total leads her to the calculation that produced it.